**Claude Opus 5.6 at fast speed: where?**

On the two Google Cloud platforms. Fast mode runs the same model with a faster inference configuration, and for Claude Opus 5.6 it is offered here:

* **Claude Models on Google Cloud (Anthropic managed):** Messages API and Managed Agents.
* **Claude Models on Google Cloud (Google managed):** Messages API.

Neither the Claude API nor Microsoft Foundry lists fast mode for Claude Opus 5.6. On the Claude API, the Opus model with available fast mode is Claude Opus 5.5, and Microsoft Foundry (hosted on Azure) offers fast mode for Claude Opus 5.5 too. On Google Cloud, request it by setting `speed: "fast"`; Claude Opus 5.6 needs no beta header.